**Worked example: a scheduled message as a `doc-machine`**

In the html-plan plugin, the `doc-machine` element draws a lifecycle together with the screen for each state. This example from the plugin's blocks reference models a scheduled message:

```html
<doc-machine name="msg" caption="Dashed green is proposed.">
<script type="text/plain">
machine msg initial scheduled
state scheduled   # Saved. Waiting for its time.
state sending     # The worker holds it.
state sent      final   # Moved to Sent.
state failed      # Kept, with the error.
state cancelled final   # Back in Drafts.

| scheduled | sending | sent |
| cancelled | failed | . |

scheduled -due->    sending   : at send_at
sending   -ok->     sent      : 250
sending   -fail->   failed    : error
scheduled -cancel-> cancelled : Cancel
failed    -cancel-> cancelled : Cancel
+ failed  -retry->  sending   : retry ×3
</script>
  <div data-state="scheduled"><doc-mock …>…</doc-mock></div>
  <div data-state="failed"><doc-mock …>…</doc-mock></div>
</doc-machine>
```

The text sits in `<script type="text/plain">`, the first child, where `<`, `>` and generics are safe. Without that wrapper the first stray `<` cuts the block short, and the pack step, which bundles the page into one file, reports an error.

States follow the pattern `state id [final]  # one short sentence`, and transitions follow `from -event-> to : label`. The arrow displays its label, or the event name when there is no label, so labels stay as short as `250` or `Cancel`: a key, a code or two words.

The two `|` rows position the states like ASCII art. The main path, scheduled to sending to sent, takes the top row, and the ways out sit below. With no grid the layout is automatic, and labels overlap once arrows cross.

Each `<div data-state="…">` holds the screen for one state. The reader sees the diagram, one line about the current state and that state's screen. Tapping a state moves there and lights up its outgoing arrows. Because the state is published like an answer, `<div data-if="msg=failed">…</div>` shows only while the machine is in `failed`.